Sofia's team has upgraded its collector, which now accepts traces on the standard path. Their Claude API export still posts to the old custom path, and she worries that changing it means digging up the collector token again.

The custom path is stored in `traces.endpoint_url` on their telemetry destination, the organization's registered OpenTelemetry endpoint. On an update, `null` removes it:

```json
{"traces": {"endpoint_url": null}}
```

The Claude API then posts traces to the destination's own `endpoint_url` with `/v1/traces` appended. A base of `https://gateway.example.com` yields `https://gateway.example.com/v1/traces`.

The token can stay where it is, because a change of `traces.endpoint_url` alone keeps the registered headers. On create, through `POST /v1/organizations/telemetry_destinations`, there is nothing to remove, and `null` is the same as leaving the field out.